Two Opus models, one Sonnet model and one Haiku model can have their Messages API prompts measured in advance on one AWS platform with restricted coverage. They are Claude Opus 4.5 and Claude Opus 4.6, Claude Sonnet 4.6, and Claude Haiku 4.5. The platform is Amazon Bedrock (bedrock-runtime), where token counting works only for those four and goes through Amazon Bedrock's `CountTokens` API.